**I validate everything strictly. Should my schema for the Agent SDK's context usage object reject keys it doesn't know, so I catch breaking changes early?**

Don't reject them for this type. Claude Code evolves `SDKContextUsage`, the structured `/context` report in the TypeScript Agent SDK, additively: new data arrives as optional fields, and existing fields aren't reshaped. An unfamiliar key is therefore the normal way the type grows, and a validator that fails on unknown keys would break on such an addition. Read the fields your application knows, such as `total_tokens` or `categories`, and ignore any others that appear.